The agent definition in Claude Managed Agents (beta) holds the system prompt and the model. They are the same fields used in a Messages API loop, and migration moves them onto the agent, which Python code creates with `client.beta.agents.create()`. Three routes exist for injecting context into the agent's work: the system prompt, file resources, and skills.